An IT administrator, Ken, is asked by the legal department which systems their new regulation-tracking tool can reach out of the box, and how it could follow an agency that has no ready-made connection.

The `regulatory-legal` plugin in Anthropic's claude-for-legal repository ships with what its README calls the general bucket of connectors, defined in `.mcp.json`. There are two. The Slack connector can search messages, read channels and find discussions. The Google Drive connector can search, read and fetch documents.

On the second question, additional regulatory feed connectors can be added when partner URLs are available. The fallback is direct regulator RSS or email. Ken can tell the lawyers that Slack and Google Drive come included, and that further feed connectors depend on those partner URLs.